# How to Handle the Opening Moves of a Memory-Enabled Claude Session

A long job, such as migrating a product catalog, can span several conversations. The Claude API memory tool lets Claude keep progress files under `/memories`, which your application stores. This Python SDK request enables it, and the tool needs no beta header:

```python
import anthropic

client = anthropic.Anthropic()

message = client.messages.create(
    model="claude-opus-5-6",
    max_tokens=2048,
    messages=[{"role": "user", "content": "Continue the catalog migration."}],
    tools=[{"type": "memory_20250818", "name": "memory"}],
)
```

**Step 1: Send no memory protocol of your own.** With the tool in `tools`, the API extends the system prompt automatically. The added text directs Claude to `view` memory before anything else, to log status, progress and thoughts during the work, and to assume interruption, because a context reset can come at any moment.

**Step 2: Separate empty from missing.** A first `view` of `/memories` on an empty store is not an error. A `view` of an absent file or directory is one, and the recommended wording looks like this:

```text
The path /memories/migration.txt does not exist. Please provide a valid path.
```

Put the message in the `content` of a `tool_result` and set `is_error` to `true`.

**Step 3: Store the first progress file.** A `create` call carries the location in `path` and the contents in `file_text`:

```json
{"command": "create", "path": "/memories/migration.txt", "file_text": "Batch 1 done\nBatch 2 next\n"}
```

After writing it, return `File created successfully at: /memories/migration.txt`.

**Step 4: Guard every call.** Your code, not the API, performs these file operations, which makes their security safeguards your responsibility. Validate each path in each command so that nothing outside `/memories` can be reached.